Disabling a Keycloak user is how an administrator stops an agent when Keycloak accepts workload authorization grants from a self-hosted Claude Managed Agents deployment. Each agent and subagent has its own user, so disable each user that the deployment's operator names. A token issued earlier can still work for 5 more minutes, unless the MCP server introspects that token each time.